`claude-lock.json` is the file where `ant apply` records the agent and environment IDs for the Linear × Claude Managed Agents quickstart. The anthropics/claude-quickstarts repository ignores this file, because every reader creates their own resources. The advice differs outside the sample repository: the Linear quickstart's README says that in a project of one's own, the file should be committed.